Priya's MCP server for a library catalog offers two things that agents can watch, new acquisitions and overdue returns, and that pair never changes while the server runs. She wonders how many options she has to fill in to announce support.

In the MCP Events extension, as defined by SEP-3415 (created 2026-10-05, for protocol revision `2026-07-28` and later), the server's settings object has a single member. `listChanged` is an optional boolean that defaults to `false`, and it says whether the server sends `notifications/events/list_changed`. Priya can leave the object empty, which declares event support with no list-change notifications:

```jsonc
"extensions": {
  "io.modelcontextprotocol/events": {}
}
```

If her server later sends that notification, she would write `{"listChanged": true}` as the value instead.